Kwame builds automation for a university research lab. The lab manager wants a spreadsheet row for any member of the lab's Anthropic organization she asks about, and Kwame has been filling in those rows by hand from old emails. To script it, he needs to know what a lookup gives back.

The Claude API's Get User endpoint, `GET /v1/organizations/users/{user_id}` in the beta organization API, fetches one member by ID. Its example 200 response is a JSON object with six fields:

```json
{
  "id": "user_01WxYzAbCdEfGhJkMnPqRsTu",
  "added_at": "2024-10-30T23:58:27.427722Z",
  "email": "user@example.com",
  "name": "Jane Doe",
  "role": "admin",
  "type": "user"
}
```

Going by that example, Kwame can create columns for `id`, `added_at`, `email`, `name`, `role` and `type`, then copy each value from the parsed JSON into the matching cell.